A magazine's layout editor finds that her typography kit was left behind when the team's work moved from claude.ai/design to Claude. She has been deleting files at random, hoping to hit the culprit.

Standalone Claude Design has a check that names the problem files. Anyone who can edit the design system can fix file or size problems:

1. Open the design system in the standalone version.
2. Click "Check" on the "Check whether this design system can move to Claude" card.
3. Fix the files the check lists, for example by renaming, shrinking, converting, or removing them, depending on the reason.
4. Click "Check again" until it says "Nothing found in the way."
5. Move the design system the same way as a project.

The standalone version closes on December 14, 2026, so she needs to finish before then.